**"Read the project's README" with no address attached**

*People type things like "check that vendor's pricing page" and never include the link. As far as I know, Claude's web fetch tool is useless without a URL. Correct?*

Not quite. If a user names a specific resource, such as a particular article, a README, a pricing page or a documentation section, a supported model like `claude-opus-5-6` can still fetch it. The condition is that the web search tool is enabled in the same Messages API request. Claude uses web search to locate the resource first, and then web fetch retrieves its content. URLs from earlier web search results count as URLs that Claude is allowed to fetch, which is why the two tools work as a pair.